# How to Run the Two-Pass CDK Deployment of the Long-Horizon Coding Agent Demo

The Long-Horizon Coding Agent demo (the archived repository anthropics/riv2025-long-horizon-coding-agent-demo) deploys its AWS infrastructure as a CDK stack. That stack attaches policies to the AgentCore execution role, an IAM role whose name is passed in with `-c agentCoreRoleName=<ROLE_NAME>`. A fresh AWS account has no such role yet. The project's LEARNINGS.md calls this a chicken-and-egg problem: the first deploy to a new account failed, and the rollback left behind an orphaned ECR repository. The recorded fix deploys the stack twice.

**Step 1.** Delete the orphaned ECR repository by hand in the AWS console.

**Step 2.** Deploy with an empty role name, which lets the stack create its other resources:

```bash
make deploy-infra AGENTCORE_ROLE_NAME=""
```

This pass is safe because `infrastructure/lib/claude-code-stack.ts` gates the entire policy attachment block on `if (agentCoreRoleName)`. Without a role name, the attachments are skipped.

**Step 3.** Create the AgentCore execution IAM role manually. Give it a trust policy, the document that says who may assume the role, allowing `sts:AssumeRole` for the service principal `bedrock-agentcore.amazonaws.com`:

```json
{
  "Version": "2012-10-17",
  "Statement": [{
    "Effect": "Allow",
    "Principal": {"Service": "bedrock-agentcore.amazonaws.com"},
    "Action": "sts:AssumeRole"
  }]
}
```

**Step 4.** Deploy again, this time with the role name, so that the generated policies are attached to the role that now exists:

```bash
make deploy-infra
```

In the placeholder convention of LEARNINGS.md, `<ROLE_NAME>` stands for the execution role's name, for example `claude-code-agentcore-role`.